**The Keys section and admin.claude.com: last step of key rotation at offboarding**

The **Keys** section of the claude.ai API settings page is one place to delete old Admin API keys. Find it under **Organization settings**, then **API** (https://claude.ai/admin-settings/api-access). The other place is the API keys page of admin.claude.com (https://admin.claude.com/api-keys). Deletion comes last when a Claude Enterprise organization offboards someone who created keys: create replacement keys, switch your integrations to them, and only then delete the old ones. The rotation is needed because a key's secret works for anyone who has a copy.